A new Helm pod that shows `Running` without becoming Ready has two explanations to examine in a Claude Enterprise MCP tunnel rollout: a tunnel client that never connects, and a tunnel at capacity. Testing the connection alone isn't enough. Capacity is one of two conditions, along with an `exceeds limit 100` message in the log, under which every check of the tunnel client's `doctor` command still passes.